**Two reasons to omit `temperature` and `top_p` with Claude**

`temperature` and `top_p`, the sampling fields in an OpenAI SDK request, are safest left out when the request goes through the Claude API's OpenAI SDK compatibility layer. The first reason is rejection: on Claude 4.7 and later models and Claude Mythos Preview, a `temperature` below 1 or a `top_p` other than `0.99` returns a 400 error. The second concerns the text watermark. Depending on the model, text generated with either field set to something other than the Claude API's default might not carry it.